**Q: I put `forceLoginMethod` and `forceLoginOrgUUID` in our Claude Code managed settings. That restricts Cowork sign-in to our organization too, right?**

It doesn't. Cowork tasks in Claude Desktop skip both checks, because Claude Desktop is what signs the task in. For Cowork (local mode), set `forceLoginOrgUUID` in the Claude Desktop policy, which your device management tool installs. Use your organization ID, which an Owner can copy from claude.ai admin settings.

On macOS, in the `com.anthropic.claudefordesktop` preference domain:

```xml
<key>forceLoginOrgUUID</key>
<string>xxxxxxxx-xxxx-xxxx-xxxx-xxxxxxxxxxxx</string>
```

On Windows, under `HKLM\SOFTWARE\Policies\Claude`:

```reg
"forceLoginOrgUUID"="xxxxxxxx-xxxx-xxxx-xxxx-xxxxxxxxxxxx"
```

Check the value before deploying. If Claude Desktop can't read it as an organization ID, nobody can use the app on that computer.